**Environment config: one sandbox definition, many agents**

The environment config in Claude Managed Agents describes the sandbox where an agent's tools execute. It is separate from the agent config, which holds the tools, skills, model and system prompt. Environments are shared across agents and are not tied to any single one. A report-writing agent and a code-review agent, for example, can both run their sessions against the same environment. When setting up another agent, look for an existing environment that fits before creating a new one.